Credential precedence in the beta SDK client for Claude Platform on AWS (`AnthropicAWS` in Python) determines which authentication is used. With Python option names, the order is:

1. `api_key`, sent as an `Authorization: Bearer` header
2. `aws_access_key` plus `aws_secret_key`, using AWS SigV4 request signing
3. `aws_profile`, using SigV4 with the named profile
4. The `ANTHROPIC_AWS_API_KEY` environment variable, sent as `Authorization: Bearer`
5. The default AWS credential provider chain, using SigV4

Values passed at client creation outrank the environment variable, which outranks the default chain.